A purchasing issue or a production issue in Infor M3 can affect customer orders and other orders that depend on it. Tracing that effect, and then correcting it in the system, is the workflow described in the listing for a Claude marketplace plugin. The plugin that claims this capability is Infor, which connects Claude to Infor CloudSuites starting with M3.